**Q: I already have hand-written `autoMode` settings. Will `/auto-mode-setup` in Claude Code wipe them?**

The rules you wrote are kept. When `~/.claude/settings.json` already holds `autoMode` entries, Claude Code starts by asking whether to add to your environment list or replace it, and your rules survive either choice.

Watch the `"$defaults"` entry, the literal string that keeps the auto mode classifier's default environment entries alongside yours. Adding to the `environment` list keeps any `"$defaults"` entry in it. Replacing the list loses that entry, so put it back if you want the default entries:

```json
{
  "autoMode": {
    "environment": [
      "$defaults",
      "Source control: github.example.com/acme-corp and all repos under it"
    ]
  }
}
```